An agent name you never chose can show up on a thread in Claude Managed Agents (beta). It came either from the workflow (the program your session agent wrote to run other agents) or, if the workflow gave none, from the server. The same thread runs on a system prompt and description from the workflow, not on the session agent's system prompt, and its `agent` field lacks an `id` and a `version`. The field's `type` is `inline`, marking an inline agent.